**Removing the pull request badge from Claude Code's prompt footer**

The footer of the Claude Code prompt has a badge for PR review status, backed by a pull request check. To switch off both the badge and that check, use `prStatusFooterEnabled`. Location matters here: as a global config key, it goes in `~/.claude.json`, which is a different file from the user settings file `~/.claude/settings.json`. The user, project, local and managed settings files are outside its scope.